**How missed webhook deliveries are recovered in the Daytona demo**

A missed webhook delivery is made up for by the next one that arrives in the Daytona demo of anthropics/claude-quickstarts. Recovery works because every delivery causes the whole work queue of the self-hosted environment to be drained, including managed-agent sessions whose own deliveries never came through. The event being delivered, `session.status_run_started`, therefore serves as nothing more than a wake-up signal.